**Isn't Claude Code basically autocomplete with a chat window? A skeptical coworker says so and I don't have a good comeback.**

Claude Code does more than complete a single line. It handles tasks that require reasoning across the repository, such as explaining an unfamiliar file, tracing a bug across services, or drafting a migration plan. For your coworker, Anthropic's Claude Code champion kit suggests showing the difference with a two-minute live demonstration. Pick one of those tasks, for example a file your coworker has never worked in, and have Claude explain it while they watch. A brief demo of that kind is the kit's recommended response to this exact question.